The TRES Finance plugin is the official plugin of TRES Finance for Claude Code, and it is listed in the anthropics/claude-plugins-community repository on GitHub. Its README describes its coverage as blockchain accounting workflows, ledger management and transaction analysis. The plugin is organized as a set of skills under a `skills/` folder. One of them is `tres-asset-balance-validation`, which handles balance validation against DeBank, including DeFi positions.